**Long task running in Claude Code, need my terminal back. Options?**

Use `/background [prompt]`, or its alias `/bg`. It detaches the current session so that it keeps running as a background agent, and your terminal is freed. Any prompt that you add is sent as one more instruction before the session detaches.

```
/bg run the full test suite and fix what fails
```

To monitor the detached session, run `claude agents`.

If you want to keep working in the current session, `/background` is the wrong choice. Use `/fork`, which copies the conversation into a new background session while the one you're in keeps running.